Before approving a vendor, Kwame, an IT manager at an engineering consultancy, writes down which security duties each party takes on. His team plans to give Claude access to internal MCP (Model Context Protocol) servers, and he needs the vendor's column filled in.

MCP Tunnels, currently in private beta, treats security as a responsibility shared between Anthropic and the customer's organization. Anthropic takes three duties. It ensures that only Anthropic can access tunnels. It validates the customer's CA (certificate authority) certificate before connecting to the customer's MCP Gateway, the component deployed in the private network. It ensures that Claude sends requests only to tunnels owned by the customer's organization. Kwame's own column still has entries, such as securing the tunnel token and TLS private keys, because those remain his organization's job.